# The `content` field of a Messages API message

`content` is the field of each input message in the Claude Messages API `messages` parameter that carries what was said. It takes either a single string or an array of content blocks, where each block has a specific `type`. A string is shorthand for an array holding one block of type `"text"`, so these two messages are equivalent:

```json
{"role": "user", "content": "Hello, Claude"}
```

```json
{"role": "user", "content": [{"type": "text", "text": "Hello, Claude"}]}
```